**Runbook: "This organization already has an active connection"**

Use this runbook when an app on Claude Platform OAuth linked billing (beta) receives `user_profile_already_linked` and `error_description` starts with those words. A connection is the record tying a customer's Claude organization to one of the app's user profiles. An organization can hold only one connection to the app at a time, and this one already has it through another profile. A description that starts `This user profile already has an active connection` is a different case: the profile that was sent is linked to another organization.

Two limits shape the work. The error doesn't name the profile that holds the connection, so someone has to look for it. No earlier check catches the conflict either, because the pushed authorization request succeeds.

1. Open the User profiles page at platform.claude.com/customers/user-profiles.
2. Look for another profile of the same customer that shows as **Linked**.
3. If one turns up, ask the customer to confirm that the linked organization is theirs. Anthropic doesn't show which organization a profile is linked to.
4. Once confirmed, pick one of two routes:
   * Bill the customer through the profile that is already linked.
   * Unlink that profile, then send the customer to approve again with the profile that was refused.
5. If none of this customer's profiles shows as **Linked**, the person might have selected an organization that belongs to another of your customers. Send them to approve again, and ask them to check which organization they select.

Record the refused profile in the ticket, since the unlink route in step 4 needs it for the new approval.